With his wrist in a cast after a cycling fall, Andre can barely type, yet his release is due on Friday. He uses Claude Code on a Mac, on Desktop and sometimes on his iPhone.

Voice input lets him dictate prompts to Claude Code instead of typing them, and the method depends on where he is working. In the CLI, he runs `/voice` and then holds the space bar. On Desktop, he presses the voice button, shown as a microphone icon. On iOS, he enables dictation in the system settings. On macOS, hitting fn twice starts system dictation in any terminal.

Claude Code's voice capability is off by default and may be disabled by an organization's policy. If `/voice` returns "not available", Andre's administrator has likely not enabled it for the workspace.